# Reference card: Claude API compaction in the TypeScript SDK

Compaction is a beta feature of the Claude API for long conversations. Once a request's input tokens reach a trigger, the server automatically summarizes the earlier context.

| Item | Value |
|---|---|
| Status | Beta |
| Models | Fable / Mythos 5/5.1/5.2, Opus 4.6+, Sonnet 4.6+ |
| Default trigger | 150K input tokens |
| Where the summary is made | On the server |
| Method | `client.beta.messages.create` |
| Beta flag | `betas: ["compact-2026-01-12"]` |
| Request parameter | `context_management: { edits: [{ type: "compact_20260112" }] }` |
| History type | `Anthropic.Beta.BetaMessageParam[]` |
| Text block type | `Anthropic.Beta.BetaTextBlock` |

**Two strings, one date.** The flag in `betas` is written with hyphens (`compact-2026-01-12`). The edit type inside `context_management` has an underscore followed by an unbroken date (`compact_20260112`). A compaction request sends both.

**Beta method, beta types.** The feature's beta status is the reason the call goes through `client.beta.messages` and the types come from `Anthropic.Beta`.

**Reading the reply.** The response content may include a `compaction` block besides the text, so select the text block by its `type`. The type guard lets TypeScript treat the match as a text block, and `?? ""` covers a response with no text block.

```typescript
import Anthropic from "@anthropic-ai/sdk";

const client = new Anthropic();
const messages: Anthropic.Beta.BetaMessageParam[] = [
  { role: "user", content: "Help me outline a novel" },
];

const response = await client.beta.messages.create({
  betas: ["compact-2026-01-12"],
  model: "claude-opus-5-6",
  max_tokens: 16000,
  messages,
  context_management: { edits: [{ type: "compact_20260112" }] },
});

const textBlock = response.content.find(
  (b): b is Anthropic.Beta.BetaTextBlock => b.type === "text",
);
console.log(textBlock?.text ?? "");
```